**One certificates path, two methods**

Adding a certificate for a tunnel and listing a tunnel's certificates go through the same path in the Claude API's organization endpoints, with the tunnel's ID filled in for `{tunnel_id}`:

```
/v1/organizations/tunnels/{tunnel_id}/certificates
```

A GET request to this path is the listing operation, and a POST request is the creation operation. On the MCP Tunnels reference page, where both carry the Deprecated label, the GET is called List Tunnel Certificates and the POST is called Create Tunnel Certificate.